**Same partial object, different outcome on create and update?**

*I share one helper for creating and updating Claude Managed Agents environment-variable credentials. Can I treat a missing key in `injection_location` the same way in both?*

No. `injection_location` has two booleans, `header` and `body`, that choose where in an outbound request the vaulted secret is substituted, and a missing one is read according to the operation.

- **Create:** an omitted field defaults to `false`, so `{"header": true}` produces a header-only credential.
- **Update:** fields merge individually, so `{"body": false}` turns off body substitution and leaves `header` as it was.

Sending `{"header": true}` as an update therefore doesn't switch the body off. A helper that always sends both booleans avoids the ambiguity. At least one must end up enabled, or the request returns 400.